**I'm new to running several Claude Code sessions. After I ask to be told when one finishes, what will I actually see on screen?**

Each side displays a line. The session being watched prints one saying that another process asked to be told when it is next idle, meaning it has finished a turn with nothing queued. When the notice arrives, the session that asked prints a line naming the watched session. That line can also carry the time the watched session's turn finished and a one-line status from that turn. If the asking session happens to be idle at that moment, Claude Code begins a new turn with the notice. Both sessions must be on the same machine and on Claude Code v2.1.236 or later.